An infrastructure engineer, Kofi, is writing a job that retags his agents' stored secrets. The job already has an AWS access key, secret key and session token in its environment, and he is hunting for an Anthropic API key to add.

On Claude Platform on AWS, the curl request for Update a Credential uses what Kofi already has. It authenticates with AWS SigV4 request signing rather than a Bearer API key. Three curl options do the work:

```bash
--aws-sigv4 "aws:amz:$AWS_REGION:aws-external-anthropic" \
--user "$AWS_ACCESS_KEY_ID:$AWS_SECRET_ACCESS_KEY" \
-H "x-amz-security-token: $AWS_SESSION_TOKEN"
```

The first names the region and `aws-external-anthropic`, the second supplies the key pair, and the third passes the session token. Kofi attaches them to a POST to `https://aws-external-anthropic.$AWS_REGION.api.aws/v1/vaults/$VAULT_ID/credentials/$CREDENTIAL_ID`, which updates a credential in a vault. This is a beta endpoint, called with `anthropic-beta: managed-agents-2026-04-01`.